# Tunnel certificates in the Claude API's Tunnels API

The Claude API exposes the certificates attached to a tunnel through the List Tunnel Certificates endpoint, `GET /v1/tunnels/{tunnel_id}/certificates`. A call returns the certificates registered on one tunnel, which is identified by the only path parameter, `tunnel_id`. That value is a string holding the tunnel's ID, written in the form `tnl_...`.

This endpoint belongs to the Tunnels API, which is in research preview. Two consequences follow. Each request needs the header `anthropic-beta: mcp-tunnels-2026-06-22`, and the API may change without a deprecation period.

A successful response has two top-level fields. The first, `data`, is an array of `BetaTunnelCertificate` objects sorted by `created_at` in descending order, so the most recently created certificate comes first. The second, `next_page`, is either a string cursor for the following page or null when no results remain.

An example 200 response looks like this:

```json
{
  "data": [
    {
      "id": "id",
      "archived_at": "2019-12-27T18:11:19.117Z",
      "created_at": "2019-12-27T18:11:19.117Z",
      "expires_at": "2019-12-27T18:11:19.117Z",
      "fingerprint": "fingerprint",
      "tunnel_id": "tunnel_id",
      "type": "tunnel_certificate"
    }
  ],
  "next_page": "next_page"
}
```

Seven fields appear on the certificate in this example: `id`, `archived_at`, `created_at`, `expires_at`, `fingerprint`, `tunnel_id` and `type`. The three fields ending in `_at` hold timestamps, and `type` carries the value `"tunnel_certificate"`.